Chamelio describes itself as an AI-native intelligence platform for in-house legal teams. It has a listing on the Claude marketplace, where it offers a connector that links Claude to a Chamelio account. The listing sums up the connector in one line: "Search contracts, track and start legal workflows, and ask Chamelio's AI legal agent."